Pinning a Claude project makes it quickly reachable from the projects and chats list, which is visible when hovering over the left side of the account. On the Projects page, click the three dots ("..." button) at the upper right corner of the project and select "Pin." Inside an open project, click the pin icon in the upper right corner instead. The project then appears among the pinned items in the left side panel.